# Questions and Answers: The "Claude with Amazon Bedrock" MCP Chatbot

These answers concern the command-line chatbot built in the Claude Academy course "Claude with Amazon Bedrock", a project that pairs a Model Context Protocol (MCP) client with an MCP server.

**What is the difference between `@` and `/` at the prompt?**
The `@doc_name` syntax mentions a document. The `/command_name` syntax executes a command.

**How can a user see which documents are available?**
Typing `@` in a prompt brings up a list, with names such as deposition.md, design.md, financials.md, outlook.md, plan.md and spec.md.

**What label do those entries carry?**
Each one is marked "Resource".

**Which component deals with what the user types?**
The MCP client does, since it is responsible for user interaction and the chat interface. The project's other two main components are the MCP server, which provides tools for document operations, and the in-memory document storage.

**Is the MCP client part of the MCP server?**
No. The MCP client is contained in the application's own server. The MCP server is separate, and the two exchange communication in both directions.

**Can Claude change a document, or only read it?**
The project gives Claude both reading and editing capabilities. The MCP server implements one core tool to read document contents and a second to update them.

**Which syntax fits a question about the financials document?**
Use a mention, because the goal is to refer to a document rather than run a command:

```
Summarize @financials.md
```